`token_endpoint_auth_methods_supported` is the discovery document field that lists how a client can authenticate at the token endpoint when signing in with Claude (beta). It names three methods: `private_key_jwt`, `client_secret_post` and `none`. A companion field, `token_endpoint_auth_signing_alg_values_supported`, lists twelve signing algorithms for that authentication: `ES256`, `ES384`, `ES512`, `ML-DSA-44`, `ML-DSA-65`, `ML-DSA-87`, `PS256`, `PS384`, `PS512`, `RS256`, `RS384` and `RS512`.